**Who is Charm Industrial, and why does Anthropic have a customer story about them?**

Charm Industrial is a carbon removal company, meaning its business is taking carbon out of the atmosphere and storing it permanently. It appears in Anthropic's customer case studies because it uses Claude in its operations. The case study, titled "Charm Industrial accelerates carbon removal operations with Claude," gives a short profile of the company: its size is listed as small, its location as North America, and the product it uses as the Claude Platform. For industry, Anthropic files Charm Industrial under the category "Beneficial Deployments."